**`AWS_REGION` for the C# and Ruby Bedrock clients**

`AWS_REGION` is the environment variable that supplies the AWS region to two Anthropic SDK clients for Claude on Amazon Bedrock (`bedrock-runtime`): the C# `AnthropicBedrockClient` built from `AnthropicBedrockCredentialsHelper.FromEnv()`, and the Ruby `Anthropic::BedrockClient.new` called with no arguments. With a regional model ID such as `us.anthropic.claude-opus-4-6-v1`, the variable must hold a region that the prefix covers, for example `us-west-2`.

```csharp
AnthropicBedrockClient client = new(
    await AnthropicBedrockCredentialsHelper.FromEnv()
    ?? throw new InvalidOperationException("AWS credentials not configured.")
);
```

```ruby
client = Anthropic::BedrockClient.new
```